**Q: Anything in Claude for Legal's commercial plugin that runs on its own?**

Three agents in the `commercial-legal` plugin are scheduled agents, which means they run on a schedule rather than from a slash command. Renewal Watcher scans the contract register for cancel-by and renewal deadlines. Deal Debrief does a weekly sweep of signed agreements that have playbook deviations, and it prompts the attorney to log the context while memory is fresh. Playbook Monitor watches the deviation log and proposes playbook updates when a clause has drifted. As with everything in Anthropic's Claude for Legal repository, their output is a draft for attorney review, and Playbook Monitor's updates are proposals.